One token for every four characters is the rule of thumb that the Claude Cookbook's January 2026 session memory compaction recipe uses for a quick size estimate of text. Under that rule a 400-character string comes out at 100 tokens, because the calculation is `len(text) // 4`. The recipe openly labels the method rudimentary and wraps it in a Python function named `estimate_tokens`.

```python
estimate_tokens("a" * 400)  # len(text) // 4 returns 100
```